Anthropic support is the route for two Verification Portal changes that customers can't make themselves under Enterprise Frontier Safeguards (EFS), a Claude Platform beta. One is going from **Customer use** (outsiders use your product) back to **Internal use** (only your team uses Claude). The other is removing the record that an organization doesn't process protected health information (PHI). Support also handles some switches in the opposite direction, to **Customer use**. Examples are organizations whose company accepted the terms and those with Cyber Verification Program access or any form of zero data retention.